**Why adding OpenTelemetry leaves Anthropic SDK calls unchanged**

Developers who add OpenTelemetry tracing to an application that calls Claude do not have to rewrite their Anthropic SDK requests. The SDK relies on an object that the application has already registered with OpenTelemetry, one whose job is to create spans and hand them over to the exporter. That object is called the tracer provider, and registering one is what gives the SDK's spans somewhere to go.